**Troubleshooting: usage has stopped on a Claude Enterprise plan**

*Symptom.* Members of a usage-based Claude Enterprise organization can no longer use Claude because a spend limit was reached or, on a self-serve plan, the shared credit balance hit zero. A spend limit is a ceiling on spending that can be set for the whole organization or for one user.

*Who can act.* Resuming usage is a task for Owners, Primary Owners, and custom roles whose Billing permission is set to "Can manage". A blocked member who holds none of these roles needs to bring the problem to someone who does.

*Fix for self-serve plans.* There are two possible causes. If the credits are used up, purchase more. If a spend limit was reached, raise it. Both actions are done from Organization settings > Usage. Check the limits even when the balance looks healthy, because a user who hits an individual or organization limit is stopped while credits remain.

*Fix for sales-assisted plans.* These plans have no credit balance to deplete, so the cause is a spend limit. You can raise the limit, or you can leave it alone and usage will resume when the next billing period starts. Your account manager handles questions.

*Fix for AWS Marketplace plans.* A new organization billed through AWS Marketplace may find that it cannot yet raise or remove the organization spend limit. Lowering that limit is still allowed. To ask for a higher limit, contact support: select your name, then "Help," then "Get help."